A podcast search service runs Claude Haiku 5.5 over transcripts and reuses each one across several questions. Costs look tiny for single episodes and jump when a whole season goes into one prompt, and the developer's single-rate spreadsheet cannot explain it.

Claude Haiku 5.5 is priced by prompt length, and that applies to prompt caching, the reuse of a stored prompt prefix, as well. For prompts up to 100,000 tokens, a million tokens cost $0.10 as base input, $0.125 as 5-minute cache writes, $0.20 as 1-hour cache writes, $0.01 as cache hits and $0.50 as output. Over 100,000 tokens, the same five prices become $0.50, $0.625, $1, $0.05 and $2.50. Cache reads and cache writes count toward the prompt length, so a cached season still counts when determining the tier. The spreadsheet needs both sets of rates.